**When is an `application` user profile needed?**

*Saw `application` mentioned as a kind of user profile for Enterprise Frontier Safeguards. When would I make one?*

You create one on Claude Platform's whole-application path for Enterprise Frontier Safeguards (EFS), where a single approved profile covers your entire app. It applies when your application has no approved user profile and one of these is true:

- The Claude Console didn't ask about your end users when you created the workspace with EFS on or turned EFS on for it.
- You turned on EFS with the Admin API.

In either case, create the `application` user profile and request EFS approval for it through your Anthropic account team. If a profile already has whole-application approval, keep using that one.